**Q: My hook returns `terminalSequence` with an OSC 9 desktop notification, but nothing pops up in my TypeScript Agent SDK app. Is it a bug?**

That is expected behavior. `terminalSequence`, a field of the hook return type `SyncHookJSONOutput`, carries a terminal escape sequence for Claude Code to emit on the hook's behalf, such as an OSC 9 or OSC 777 desktop notification. The interactive CLI is the only place that emits it, and the Agent SDK ignores the field.

Even in the interactive CLI the content is restricted. The permitted sequences are the notification and title OSCs 0, 1, 2, 9, 99 and 777, plus BEL. If the string contains anything beyond those, the whole value is ignored, including its permitted parts.